**Q: When a check fails, what does the prior-auth-review-skill recommend? Can it deny a request?**

The outcome of a failed validation check is set by a decision policy rubric in `references/rubric.md`, and the documents of the `prior-auth-review-skill` in anthropics/healthcare describe denial differently.

The summary in SKILL.md says that STRICT policies, which cover provider verification, invalid codes and criteria marked NOT_MET, lead to an automatic DENY. LENIENT policies, which cover insufficient evidence or a missing policy, lead to an automatic PEND, an outcome that comes with documentation requests and a submission deadline. Unclear cases also fall back to PEND.

The skill's README says, however, that in default mode the AI recommends only APPROVE or PEND and never recommends DENY.